**Acceptance by AWS doesn't prove an EFS bucket works**

It is possible to set up S3 storage for Enterprise Frontier Safeguards (EFS) on Amazon Bedrock, have AWS accept the bucket, and still see deliveries to it fail. Two bucket settings lead to this, and neither should be used by the party holding the bucket. The first is a default retention under Object Lock. The second is a bucket policy that rejects any upload arriving without an encryption header.